**Q: Can someone walk me through what happens to a request when a Claude Code session sends it via the self-hosted Agent Proxy?**

A request through the self-hosted Agent Proxy (public beta) passes four steps:

1. The proxy decrypts it with its interception certificate authority (CA), which your sessions trust.
2. A request hook, if you installed one, can block or answer the request first.
3. The proxy sends Anthropic a check describing the request, and Anthropic answers what the proxy should do.
4. If Anthropic allows it, the proxy adds the credential for the request's host, when one is set up, and forwards the request from your network.

Connections to the Anthropic API and GitHub traffic with Anthropic-managed git are exceptions that skip some of these steps.